Claude Projects and Claude Skills persist in different ways. A project is a store of reference material, and its knowledge is available across all chats in that project. A Skill is a packaged process, and its instructions are applied when the Skill is invoked. Claude handles Skill selection automatically based on the request, so a Skill comes into play on relevant tasks, whereas a project's uploaded files are present for every conversation held within the project.